**How many quizzes are in Claude Academy's advanced MCP course?**

*Hi! I'm squeezing the advanced Model Context Protocol (MCP) course on Claude Academy into my lunch breaks, and I'm a nervous test-taker. Will I hit a quiz after every part? How long should I set aside?*

You will meet only one. "Model Context Protocol: Advanced Topics" has a single quiz, titled "Assessment on MCP concepts" and marked "Quiz 1 of 1". Its listed length is 8 minutes.

The quiz sits near the end, in the part named "Assessment and next steps". You reach it after the final lesson, "State and the StreamableHTTP transport", and the item that follows the quiz is the completion badge.